**Who manages the Claude Science network allowlist**

The network allowlist for the standalone Claude Science desktop app can be managed by each member individually or by the organization, and an organization setting moves it under organization control. When that setting changes, the Compliance API reports the old and new state as `previous_value` and `current_value`, both boolean or null. Look for the entry inside a `ClaudeOrganizationSettingsUpdated` activity's `updates` array, listed by `GET /v1/compliance/activities`, under the type `claude_science_managed_network_allowlist_enabled`.